A finance analyst building next quarter's software budget hears that engineering plans to automate review and fixes for code changes. He needs to know what drives the bill and whether it can be capped.

Anthropic bills Claude Ship usage on tokens, so turning it on can add to an organization's costs. Four things determine the amount: the number and size of pull requests covered, the review level (Quick, Standard, or Deep), how often reviews run, and how much work PR Steward does. PR Steward is the agent that works on failing checks, merge conflicts, and review feedback.

For a cap, admins can set spend limits for Code Review and PR Steward. One item is counted separately: when a developer runs the `/ship` command in Claude Code, that counts as regular Claude Code usage.